Olu has just taken over as lead of a customer success team. Claude posts a summary in the team's Slack channel on some mornings, and he isn't sure what recurring jobs his predecessor set up or whether last Monday's ran. He has been scrolling back through channel history to work it out.

In Claude Tag these recurring jobs are routines, and each channel's Configure page on claude.ai lists them. Olu clicks **Configure** in the footer of a Claude reply in the channel and opens the **Scheduled tasks** tab. For every routine in that channel, the tab shows its schedule, its status, and its last run.

To change a routine, Olu talks to Claude in the channel itself.